**First agent project! Claude will save whole files through a tool of mine. Is that the sort of tool eager input streaming is meant for, and how is it laid out?**

It's a typical case, since the `contents` parameter carries an entire file and would otherwise be buffered until complete. In a streamed Claude API request, the definition looks like this:

```json
{
  "name": "write_file",
  "description": "Write text to a file",
  "eager_input_streaming": true,
  "input_schema": {
    "type": "object",
    "properties": {
      "path": {"type": "string"},
      "contents": {"type": "string", "description": "Full file contents"}
    },
    "required": ["path", "contents"]
  }
}
```

`eager_input_streaming` is a sibling of `name` and `description` and stays outside `input_schema`. The schema holds two required strings, `path` and `contents`. Use the flag only if your client can handle invalid JSON, and validate the input before writing the file.